A community theater's volunteer developer plans to let a coding agent build a ticketing site over a dozen evenings. On an earlier project the agent jotted notes whenever it happened to, and later evenings had little reliable to start from.

Claude's memory tool, which keeps files across sessions in storage that the application controls, has a multisession software development pattern for projects spanning multiple agent sessions. It replaces ad hoc notes with a deliberate setup. The first run is an initializer session, and before any substantive work it creates:

1. A progress log, tracking what has been done and what comes next.
2. A feature checklist defining the scope of work, such as seat map, checkout and confirmation emails.
3. A reference to any startup or initialization script that the project needs.

Work on the ticketing code begins once these memory files exist.